**We're porting a citation flow from the Messages API to Managed Agents. I assumed I could keep dropping `search_result` blocks into user messages and read citations off the agent's reply. Anything different?**

Both assumptions need changing. A `search_result` block holds your own content plus a source and title for Claude to cite, and Managed Agents accepts these blocks only in tool results. Placing them directly in a user message works in the Messages API but not in Managed Agents, so have a tool return them. In each block, set `citations.enabled` to `true`, written as `"citations": {"enabled": true}`. On the output side, `agent.message` events in Managed Agents don't include citations, so don't write code that expects to find them there.